**`platform.claude.com/data-controls/retention`: procedure**

This Claude Console page lets an organization with legacy zero data retention (Legacy ZDR) enable 30-day retention for a single workspace:

1. Choose the workspace from the dropdown menu at the top.
2. Select **Standard data retention**.
3. Click **Save**.
4. Review and accept the data retention terms in the confirmation dialog. Retention stays off until they are accepted.

**Warning:** if the organization's Business Associate Agreement (BAA) covers protected health information (PHI) only when ZDR is used, keep PHI out of a workspace with 30-day retention.